A `429` error when a client opens an event stream on a self-hosted Claude Managed Agents server can mean that the session has used up its stream allowance. Streams for the session and for its threads count together, and each server permits 64 of them by default. An operator can change that number, or remove the cap with `0`, through `limits.max_streams_per_session`. The corresponding environment variable is `CMA_LIMITS__MAX_STREAMS_PER_SESSION`.